**Q: A former EFS customer's cloud admin wants to revoke Anthropic's permissions on their bucket and key as soon as we delete their user profile. Is that fine?**

Ask them to hold off. When you delete the user profile of an Enterprise Frontier Safeguards (EFS) customer on Claude Platform, the customer should keep the bucket, any key, and Anthropic's access to both. Archiving the linked workspace detaches the bucket during the deletion process, but that isn't a signal to remove the bucket, the key or the permissions.

Talk to your Anthropic account team before the customer removes that access. The guidance for changing or stopping use of a bucket describes how the customer keeps these resources in place.